A data scientist starts a fresh sandbox for each experiment and keeps forgetting the extra step that lets low-risk access requests go through without her sign-off. The NVIDIA OpenShell CLI can fold that step into creation:

```
openshell sandbox create --approval-mode auto
```

The OpenShell v0.1.2 policy advisor guide, included unmodified in anthropics/claude-quickstarts, describes this command as a shorthand. It writes the sandbox-scoped `proposal_approval_mode` setting at create time, the same setting that `openshell settings set <name> proposal_approval_mode auto` sets. That setting decides whether policy proposals, an agent's requests for new network rules, can be approved automatically, and without it the default is `"manual"`. Because the flag writes at sandbox scope, a gateway-scoped value set with `--global` still wins when both exist.